What should the opening pledge of a trial protocol promise? A medical writer at a university hospital asks this while starting a Phase 3 document from the NIH/FDA clinical trial protocol template, which ships with the clinical-trial-protocol skill in Anthropic's anthropics/healthcare repository.

The pledge is called the Statement of Compliance, and it comes before Section 1. It must state that the trial will be conducted in compliance with three things: the protocol itself, International Conference on Harmonisation Good Clinical Practice (ICH GCP), and applicable state, local and federal regulatory requirements.

The writer does not have to compose it from nothing. The template offers two example statements, numbered (1) and (2) and separated by "OR", and instructs the author to select one. He keeps the one he chooses, removes the other, and deletes the italic instruction text, as the template directs for all instructions.